Aisha maintains the CI workflows for a logistics startup. Developers' laptops already send Claude Code traffic through the company's LLM gateway, a proxy in front of the model provider, and she wants the automated runs on GitHub to take the same route.

Claude Code GitHub Actions reads `ANTHROPIC_BASE_URL`, `ANTHROPIC_API_KEY`, and `ANTHROPIC_CUSTOM_HEADERS` from environment variables. To route it through the gateway, Aisha sets the base URL and the credential in an `env` block on the action's step. For a gateway that reads the `x-api-key` header, the step looks like this:

```yaml
steps:
  - uses: anthropics/claude-code-action@v1
    env:
      ANTHROPIC_BASE_URL: https://llm-gateway.example.com
      ANTHROPIC_API_KEY: ${{ secrets.GATEWAY_API_KEY }}
```

She must also remove any `anthropic_api_key` input, since it overrides `ANTHROPIC_API_KEY`. A bearer-token gateway additionally needs `ANTHROPIC_AUTH_TOKEN` set to the same key.